# Citation verification in Contract Reasoning

Contract Reasoning, a skill in Anthropic's experimental Claude for Healthcare plugin, delivers both its plan and its answer in chat. The answer is assembled from findings, which are recorded results that carry a supporting quote from a contract. Verification happens at insert time, when a finding is written to the local SQLite database. The check is a substring test, so the quote must appear verbatim in the document's text.

Several files in the server directory `servers/documents/` support this. `ingest.mjs` extracts the text from the contracts. `schema.sql` defines the tables, views and triggers, and citations are verified against `documents.content` as they are inserted. `citations.mjs` is the module that implements citation verification, while `engine.mjs` holds the machinery of a run. The skill's README states that exact citations are checked through schema triggers and that citations are immutable after insert.

The check does not depend on who wrote the row. The primary reading pass, `sweep.mjs`, runs a separate toolless `claude -p` extraction for each document. Each such session has every tool disabled and can only emit findings. Its rows go through the engine and are verified in exactly the same way as rows written by reader agents, the subagents that also read contracts.

One narrow exception applies. Some evidence is non-contiguous, such as table cells. Citations of that sort are marked `judged`. They are model-attested, with a recorded audit reference, rather than substring-verified. The column `citations.kind` records which kind a citation is.